Someone at a solar installer's scheduling team ran the server lookup before an upgrade and got a blank line back. The company's site-visit agents run on self-hosted Claude Managed Agents on Kubernetes, where the server's Deployment is found by its label:

```bash
server=$(kubectl -n cma-server get deployment -l anthropic.com/role=server -o jsonpath='{.items[*].metadata.name}')
echo "$server"
```

Empty output is the cue to check that `kubectl` points to the right cluster. Once `echo` prints a name, keep `$server` for the final shutdown step, which comes after sessions have finished, the dispatchers are stopped, and the sandbox pods are deleted:

```bash
kubectl -n cma-server scale deployment/$server --replicas=0
kubectl -n cma-server wait --for=delete pod -l anthropic.com/role=server --timeout=90s
```

The first command scales the servers to zero, and the second waits up to 90 seconds for their pods to be deleted.